Users of a home-workout tracker log in with their Claude accounts. Whenever the back end wants a new ID token, the developer bounces the person through Claude's sign-in page again, and it interrupts them mid-routine.

Sign in with Claude, a beta service, has a refresh for this purpose. A refresh gives the app a new ID token without sending the user back to Claude. It relies on a refresh token, which the tracker obtains during a regular sign-in: turn on **Offline access** on the app's **Permissions** tab and include `offline_access` in `scope` in the authorization request. The token response then contains a `refresh_token`, stored with the user's `sub` value. The token belongs to a sign-in connection, which the app or the user can end.